Braintrust chose Claude after evaluating several large language models, according to Anthropic's case study of the recruiting company. Three reasons are given: performance, ethical AI capabilities, and integration with Braintrust's tech stack. The Braintrust team found that Claude excelled at producing ethical, unbiased content, which matters for professional tasks such as conducting interviews and writing job descriptions.